**Keep** is the answer to Claude Code's one-time prompt "Autocompact now defaults to 400k tokens" that leaves your saved auto-compact sizes in place for your native 1M models. Models in your `/model` picker that were on `auto`, the default window, get 1M saved. The choice doesn't reach future releases: when you switch to a model version released later, no size is saved for it.